A site reliability engineer has collected many skills and slash commands in his setup and forgets half of them. He would like follow-up suggestions that remind him of the right one, without proposing commands he doesn't have.

The next-steps plugin from the anthropics/claude-plugins-community repository takes the session's commands into account. It gets suggestions by asking a fork of the session for likely next prompts. Using `$.command.list`, it puts the session's skills and slash commands into that fork's question: plugin, user and MCP ones, with their descriptions. As a result, a suggestion can take the form `/skill arguments`, as in this line:

```
  3: /code-review high
```

A suggestion that names a command the session does not have is dropped, so the engineer isn't offered it. The `suggestSkills` option, `true` by default, governs whether the suggester is told about these commands.